When the advisor model named in the tool definition is not available, the Claude API's beta advisor tool reports `model_not_found` to the executor model that asked for advice. Two other causes concern the advisor's server-side run, called the sub-inference. Running into capacity limits yields `overloaded`, and taking so long that the run times out yields `execution_time_exceeded`. All three codes arrive in the `error_code` field of an `advisor_tool_result_error`.